**Q: Compaction kicked in sooner than my message token count predicted. I have a big cached system prompt. Related?**

Probably. In Anthropic's October 21, 2026 test on Claude Haiku 5.5, using the Messages API with compaction at a token threshold, the trigger (the prompt size at which the conversation is summarized) was compared against the whole prompt. The count included the system prompt, cache reads, and cache writes, and compaction ran at the first request whose total had reached the trigger. Cached tokens therefore counted like any others. Three additional sessions, with a 22,000-token system prompt and a trigger of 50,000 tokens, showed that the system prompt counts. To predict when compaction will run, add your system prompt to your messages, whether or not it is cached.